**We can't afford to rewrite hundreds of LLM-produced expected answers by hand. What are the options for salvaging this Claude eval?**

There are two remedies, and neither requires rewriting the whole set. The underlying problem is that scoring by similarity to a model's outputs rewards imitating that model, not being right.

One option changes the scoring. Replace reference similarity with a rubric, where outputs are graded against stated criteria, or with a pairwise judge, which compares two outputs against each other.

The other option checks the references. Have a human verify a sample of them first, before you rely on the scores.

One limit remains: if the eval compares model A with model B, A's outputs must never serve as the gold answers.